**Building a form for reviewers who answer Safety Cases. What options go in the outcome dropdown? I was planning violation / clean / inconclusive.**

Offer two options only. In Enterprise Frontier Safeguards (beta), the response file that answers a Safety Case has a top-level `determination`, which is your judgment of the Safety Case as a whole. It accepts `violation` or `no_violation`, so there is no inconclusive value.

Tie your category picker to that choice. With `violation`, the reviewer must supply one to four categories that they confirmed in `policy_categories`, with no value repeated. With `no_violation`, there must be none: drop the field or send an empty list. These fragments show both outcomes:

```json
{ "determination": "violation", "policy_categories": ["cyber"] }
```

```json
{ "determination": "no_violation", "policy_categories": [] }
```